A software engineer at a billing company is writing a parser that pulls every code-shaped string from an assistant's reply. A sentence weighing two candidate codes would put a rejected one into her output, so she needs to know whether such discussion is meant to appear.

Anthropic's `icd10-cm-skill`, part of the Claude for Healthcare plugin in the `anthropics/healthcare` repository, is written for that kind of reader. It tells Claude that its reply is consumed by a claims pipeline that reads every code string in it.

Claude is therefore directed to work through Steps 1–3 (choosing what belongs on the claim, setting the specificity, and looking up ICD-10-CM codes) using tool calls only. The skill rules out explanatory text between searches, running commentary and candidate-by-candidate analysis in prose. The only prose is the final answer, and the only code strings in it are the claim.